**Code review: a release-freeze script that archives a Managed Agents deployment**

The script below is meant to silence a scheduled deployment during a release freeze. In Claude Managed Agents (beta), a deployment runs an agent on a cron schedule. `$API_BASE`, `$KEY` and `$DEPL` are the team's own variables.

```bash
# stop the scheduled agent until the freeze ends
curl -X POST "$API_BASE/v1/deployments/$DEPL/archive" \
  -H "x-api-key: $KEY" \
  -H "anthropic-version: 2026-10-21" \
  -H "anthropic-beta: managed-agents-2026-04-01"
```

**Blocking: wrong endpoint.** The comment says "until the freeze ends", but ArchiveDeployment is terminal. It stops the schedule and leaves the deployment immutable, so this script cannot be undone afterwards. Change the path to `/v1/deployments/$DEPL/pause`. PauseDeployment suppresses scheduled triggers and is reversible.

**Missing: the other half.** Add a companion step that calls `POST /v1/deployments/$DEPL/unpause` when the freeze lifts. UnpauseDeployment picks the schedule up at the next occurrence. Occurrences that fell inside the pause are not backfilled, so nobody should expect catch-up sessions to appear.

**Suggestion: an explicit catch-up.** If the team wants fresh output right away, `POST /v1/deployments/$DEPL/run` (RunDeployment) starts a run immediately, with `trigger_context.type: "manual"`. That endpoint works on a paused deployment, so it can be used mid-freeze without touching the schedule.

**Caution for the runbook.** The same behavior means that pausing is not a complete lock. It silences only the scheduled triggers, and a manual run sent by a teammate or another script still goes through during the freeze.